A school secretary opens a field-trip permission form and finds that its fillable boxes are named `Text1` and `Field_7` internally, with one box having no name at all. On screen, each box is clearly labeled, so the mismatch puzzles him. The `/pdf-viewer:fill-form` command file, from the PDF Viewer plugin in Anthropic's knowledge-work-plugins repository, explains it: many real-world PDFs have fields with machine names like `Text1` or `Field_7`, or no name at all. The human-readable label, such as "Date of Birth" or "SSN", is printed next to the field on the rendered page and is not stored in the field metadata.

For this reason the command tells Claude to use `get_screenshot`, which captures the page as it appears, to see what each field actually is, and then to fill it by name.